**Tool-agnostic design in Anthropic's sales plugin**

The plugins in Anthropic's knowledge-work-plugins repository on GitHub are tool-agnostic. A workflow in one of them is written around a category of software, such as CRM, chat or email, instead of a named product. The sales plugin follows this pattern. Its `.mcp.json` file pre-configures specific MCP servers, which are the connections to particular products, but any MCP server in the same category works in their place.

Plugins in the repository refer to a category in one of two ways. Many use placeholders of the form `~~category`, for example `~~CRM` or `~~email`. The sales plugin's skills use ordinary words: "the CRM", "email", "the calendar", "call transcripts". Both styles have the same effect, because the skill points at a category and any connector belonging to that category can fill it.

The CRM category, whose shared placeholder is `~~CRM`, shows how this plays out. Four servers are included with the sales plugin: HubSpot, Salesforce, Close and Monday. Salesforce carries a condition, since it needs setup at the organization level. Pipedrive, Attio, Zoho CRM and Copper are listed as other options. A skill that mentions "the CRM" therefore applies to a team connected to Close as well as to a team connected to Attio.

A connector is not required at all. Every skill in the sales plugin also runs with nothing connected, in which case the user uploads an export or pastes notes and the skill works from that material.